A sign maker worries that a spreadsheet of his customers will go out of date within a month, and he also does not want an assistant marking jobs as won on its own.

The crm-autopilot skill in Anthropic's Small Business plugin tells Claude to maintain its lightweight CRM, built for owners with no CRM, identically to its HubSpot path: same modes, same approval gates, same rules. Claude logs activity from email, calendar and transcripts. It updates the Last contact and Last activity columns automatically, drafts follow-ups on deals that have gone quiet, and keeps the Queue of deals needing a next step current. Field changes are proposed, and a deal's stage or value is never written without the owner's approval.